An analyst at a logistics company that recently set up a Claude Enterprise organization asks Claude to use a Python library it does not have. Claude can run code but cannot fetch the library.

The cause is network egress, the setting that governs outbound internet access from the sandbox used by Claude's code execution and file creation feature. With Allow network egress off, which is the default for new Enterprise organizations, Claude works with pre-installed packages only. Network access lets Claude download and install packages from approved package managers such as npm and PyPI, and reach resources needed for file creation and analysis.

An owner can change this in Organization settings > Capabilities by allowing egress to package managers only. Team plans already default to that level, and Free, Pro, Max and Ultra plans have network access enabled.